# Decision Guide: Canvas API or Raw Data Pipe in the Zoom Video SDK for Windows

An application built on the Zoom Video SDK for Windows can render a participant's video in two distinct ways. Both begin at an `IZoomVideoSDKUser`, the object that represents a participant. `GetVideoCanvas()` leads to the Canvas API, where the SDK does the rendering, and `GetVideoPipe()` leads to the Raw Data Pipe, where your code does it. The advice below follows the singleton hierarchy guide in the partner-built Zoom plugin (anthropics/knowledge-work-plugins).

**First, decide whether you need a subscription at all.** Helpers act on your own streams only. Calling `sdk->getVideoHelper()->startVideo()` or `stopVideo()` turns your camera on or off and has no effect on anyone else's. Seeing another person's video requires subscribing through that user's Canvas or Pipe.

**Choose the Canvas API for a standard video conferencing UI.** `GetVideoCanvas()` returns an `IZoomVideoSDKCanvas`. After you call `subscribeWithView(HWND, aspect, resolution)`, the SDK draws directly into your window. The guide gives three advantages: best quality, no CPU overhead and automatic scaling.

```cpp
IZoomVideoSDKUser* remoteUser = ...;
remoteUser->GetVideoCanvas()->subscribeWithView(hwnd, ...);
```

**Choose the Raw Data Pipe for custom effects, AI processing or recording.** `GetVideoPipe()` returns an `IZoomVideoSDKRawDataPipe`, on which you call `subscribe(resolution, delegate)`. The delegate is your own `IZoomVideoSDKRawDataPipeDelegate`, and it gets each frame in `onRawDataFrameReceived(YUVRawDataI420*)`. This path gives full control, so frames can be processed, filtered or recorded. In exchange, converting YUV to RGB and rendering the result are your job.

```cpp
user->GetVideoPipe()->subscribe(res, delegate);
```